Raw frames reach a Zoom Video SDK app for Windows through `onRawDataFrameReceived(YUVRawDataI420*)`, and status changes through `onRawDataStatusChanged(status)`. Both belong to your Level 5 callback, an `IZoomVideoSDKRawDataPipeDelegate`. You attach it with `subscribe(resolution, delegate)` and detach it with `unSubscribe(delegate)`; `getVideoStatus()` is available on the same object.

```cpp
pipe->subscribe(res, myDelegate)
```

That object is an `IZoomVideoSDKRawDataPipe*`, which the Zoom plugin's guide in knowledge-work-plugins obtains from `IZoomVideoSDKUser::GetVideoPipe()`.